Member sign-out through the Admin API is a Claude Enterprise access control, announced in beta on November 5, 2026. With a single Admin API call, a security team can sign a member out of Claude without removing them from the organization. The call ends the member's sign-in sessions on every browser and device, and apps like Claude Code have to sign in again. It doesn't end API keys, cloud sessions already running, or scheduled routines, and the member can sign in again afterwards.